**Configure Memory: through Claude or at configure.dev?**

Configure Memory is a Claude marketplace plugin that connects Claude to a Configure profile, a memory the user carries between AI assistants. Its listing divides the work between conversations with Claude and the configure.dev site.

| Task | Through Claude | At configure.dev |
|---|---|---|
| Saving memories | The user tells Claude to remember one thing or a few things at once, and Claude saves them | Not described in the listing |
| Bringing in memories from other assistants | Does not happen through Claude | Happens when the user sets up the account |
| Deleting | Claude can delete a memory that it saved | The user can delete anything in the profile |
| Editing | Not described in the listing | The user can edit anything in the profile |
| Disconnecting Claude | Not described in the listing | Available to the user |

Deletion appears in both columns with a different scope. For a user who changes their mind, the listing says Claude can remove a memory it saved. On the site, the user can see, edit or delete anything the profile contains.

The Claude side also determines what data Configure gets. The listing says Configure receives only what those actions send, namely the facts the user asks Claude to save, the words Claude searches for and the memories the user asks to have deleted. The user's conversations and Claude's own memory are, according to the listing, never received by Configure.